**Closing the sandbox escape hatch in Claude Code by policy**

Claude Code's sandbox has an escape hatch called dangerouslyDisableSandbox. Someone who sets policy and wants that escape hatch switched off gained a way to do it on October 30, 2025, when version 2.0.30 shipped. The control is a sandbox setting that works at policy level, and it is named `allowUnsandboxedCommands`.